**I ran the first CLI command for Bedrock ZDR setup and got a `FeatureEnabled` error. Did I break something?**

Nothing is broken. The opening AWS CLI step when requesting zero data retention (ZDR) access for end customers on Amazon Bedrock is this command:

```bash
aws iam enable-outbound-web-identity-federation
```

It turns on outbound identity federation in the AWS account, and with that on, AWS can confirm to Anthropic that the account belongs to you. When AWS answers with `FeatureEnabled`, the feature was on before you ran the command, so you can move ahead to requesting access.